**Comparison: how Claude Code's engine finds `CLAUDE.md` and how the agents-md mod finds `AGENTS.md`**

The agents-md mod is a plugin that ships inside Claude Code and reads `AGENTS.md` as project instructions, much as the engine reads `CLAUDE.md`. Its README lists seven places where the two still differ. All seven concern only the modes that load `AGENTS.md`: `claude-md-or-agents-md`, which is the default, and `claude-md-and-agents-md`. The README explains each gap as a loader fact that a plugin cannot reach through the events it has today. Three of them decide which files get picked up at all. A "nested" file below means an instruction file in a subdirectory of the project.

| Situation | Engine, for `CLAUDE.md` | agents-md mod, for `AGENTS.md` |
| --- | --- | --- |
| Text `Read` under a subdirectory | Attaches the nested file | Attaches the nested file |
| File `@`-mentioned in the prompt | Attaches | Does not attach |
| IDE's opened file or selection | Attaches | Does not attach |
| `Read` result that is a notebook, image or PDF | Attaches | Does not attach |
| Deciding whether a file is inside the working directory | Resolves a symlinked alias of the working directory first | Compares paths by spelling |
| Directory added with `--add-dir` | Can load its `CLAUDE.md` | Contributes no `AGENTS.md` |

The first four rows amount to one rule: a text `Read` is the only trigger the mod has for nested files. The fifth row matters when the working directory can be named through a symlink, since the mod does not resolve the alias. The last row means that an added directory's instructions can reach the context as `CLAUDE.md` but not as `AGENTS.md`.